**I'm new to Claude Duet. If I give it a task and halfway through it lands on a sign-in page, does it just stop dead until I type my username and password in myself?**

Not necessarily, if you have connected the 1Password connector from the Claude marketplace. When a task reaches a site that needs a login, Claude Duet can request one from 1Password and keep going with the task. You approve or deny that request in 1Password. There is one limit to keep in mind: some sites aren't supported, so the connector won't get Claude Duet past every sign-in page it meets.